**Am I right that Anthropic's Nextflow skill isn't an official nf-core project? And does Anthropic vouch for the results?**

You are right on the first point. The disclaimer of the nextflow-development skill, part of Anthropic's bio-research plugin, states that the integration is not officially endorsed by or affiliated with the nf-core community, even though it runs nf-core pipelines such as rnaseq, sarek and atacseq. On the second point, the answer is no: the disclaimer says that Anthropic does not guarantee the accuracy of bioinformatics outputs. It tells users to follow standard practices for validating computational analyses.